**Bringing established Intapp Celeste workflows into Claude projects**

Users who rely on particular workflows in Intapp Celeste may want those same workflows integrated into their Claude projects while keeping the governance their clients demand. One Claude Marketplace listing presents exactly that as its purpose: "Ensure the workflows you rely on from Intapp Celeste are available to integrate into your Claude projects with the governance your clients demand." The sentence describes the Intapp Celeste connector for Claude.